Liam, a QA automation engineer, logged in through the Claude Console earlier and has an API key from that login. He expects Claude Code's first-launch setup to recognize it, yet the login prompt appears.

The cause is `forceLoginMethod`, a setting in a Claude Code settings file that requires a particular kind of login. In Liam's case it is set to `"claudeai"`. The two values treat existing sign-ins this way:

- With `"claudeai"`, an API key from an earlier Claude Console login doesn't count as an existing sign-in.
- With `"console"`, a claude.ai account doesn't count as an existing sign-in.

When the existing sign-in isn't the required kind, the prompt appears, and the user has to log in with the kind of account that the setting names. Liam therefore logs in with a claude.ai account.